**We have some very chatty channels, and I don't want a wall of text. My understanding is that the Slack plugin's channel-digest command keeps each channel down to a handful of bullets. Is that so?**

That's correct. The channel-digest command, part of the partner-built Slack plugin in anthropics/knowledge-work-plugins, tells Claude to keep each channel's summary to 3-5 bullet points maximum. The summary is meant to cover the key activity in the channel: main topics, decisions, questions and notable messages. To choose what goes into those few bullets, Claude is instructed to "Focus on what's actionable or noteworthy." The cap is set per channel, so a busy channel and a moderately active one are held to the same maximum.